**Comparing `delete_` and `get_` Tools in the Filevine API Connector**

The Filevine API Connector lets Claude perform supported operations against the Filevine API, which is the interface the connector is built on. Its tools, the named operations shown on its Claude marketplace listing, include some that begin with `delete_` and some that begin with `get_`.

**Tools beginning with `delete_`**

Three of these are listed. Two name Taskflow buttons and one names tasks:

- `delete_Collections_TaskflowButtons`
- `delete_Projects_Forms_TaskflowButtons`
- `delete_fv_app_tasks`

**Tools beginning with `get_`**

Taskflow buttons have retrieval tools as well: `get_Projects_Collections_TaskflowButtons` and `get_Projects_Forms_TaskflowButtons`. The naming is not perfectly symmetric. The forms pair differs only in its prefix, while the collections retrieval tool contains `Projects_` and the collections delete tool does not.

For dates, the listing shows `get_deadlines_timely_calculations` for deadline calculations and `get_fv_app_Appointments` for appointments.

Contacts account for eight retrieval tools:

- `get_fv_app_Contacts`
- `get_fv_app_Contacts_2`
- `get_fv_app_Contacts_Countries`
- `get_fv_app_Contacts_PrimaryLanguages`
- `get_fv_app_Contacts_addresses`
- `get_fv_app_Contacts_emailaddresses`
- `get_fv_app_Contacts_phones`
- `get_fv_app_Contacts_projects`

Capitalization varies within that family. `Countries` and `PrimaryLanguages` start with capital letters, whereas `addresses`, `emailaddresses`, `phones` and `projects` are lowercase.

**What the two kinds share**

One condition covers both prefixes. The connector is described as respecting the permissions and access available to the connected user, so Claude's deletions and retrievals alike take place within that user's Filevine access.